Owen, a backend developer with admin access, has a bearer token for his team's deployment tool server. The connection form asks for a header name, a prefix and a last value, and he isn't sure whether the word "Bearer" belongs with the token.

When Claude Tag connects a custom MCP server with **Fixed headers**, a bearer token is entered in three parts:

* Header name: `Authorization`
* Prefix: `Bearer`
* Last field: the token itself

Owen fills in the three values and clicks **Connect**. If Claude detects that the server needs no sign-in, the tab is called **No sign-in**, and the same header goes under **Additional headers (optional)**.

The token should come from an account made for Claude. If it expires, Owen replaces the value himself.